A second-year graduate student has been told to plan her thesis carefully, but she cannot tell what belongs on Monday's list and what can wait until spring. Skill 9, the Meta-Framework, addresses that. It is a reference file of the scientific-problem-selection skill in the bio-research plugin, which lives in Anthropic's knowledge-work-plugins GitHub repository, and it guides a researcher through Skills 1-8 of problem selection in order.

The file ends with a getting-started plan sorted into four time horizons: this week, this month, this quarter and this year. The week is for setting aside time and starting the first skill. The month covers working through all eight skills. The quarter begins execution with documents that are kept current, and the year covers carrying out the project and refining the process. She can therefore read only the week's four items and begin.